**Q: I assumed an AI-native company like Anthropic had thrown out the traditional development stages entirely. Right?**

No. Anthropic Deputy CISO Jason Clinton wrote on July 21, 2026 that Claude Code and Claude Tag transformed and accelerated each stage of Anthropic's software development lifecycle, yet the names and purposes of the stages "wouldn't look alien" to a developer from a more traditional organization. The security team uses those stages as natural gates. What changed is the pace and style of work. Clinton describes the lifecycle as compressed and driven by prototypes and internal adoption (dogfooding) more than by lengthy planning cycles. Traditional roles such as frontend, backend and design are blurred, and reviews and approvals still have humans in the loop but are also driven by agentic loops.